A language tutoring app written in C# lets a teacher change the rules during a lesson, for example to ask for shorter replies. The developer knows the new rule has to be slipped into the conversation history but is unsure where in the list it belongs.

In the Claude C# SDK, such a rule is a mid-conversation system message, written as a `SystemMessageParam` inside `Messages`, and its position is constrained. It goes right after a user message. From there, two arrangements are valid: it is the last entry in the list, or an assistant turn follows it.

```csharp
messages.Add(new UserMessageParam { Content = "How do I order coffee in Spanish?" });
messages.Add(new SystemMessageParam { Content = "From now on, keep replies short." });
```

In this request the system message comes last. Once Claude's reply is appended to the history, an assistant turn follows it, which is the second valid arrangement.